An analyst named Rosa is making a stacked bar chart with labels printed inside the colored segments. She cannot tell whether light or dark text will be easier to read on each color.

Claude Code 2.1.309 updated the bundled dataviz skill in three ways that help. The skill now says whether a label inside a colored chart fill should be white or near-black. It accepts APCA as a text-contrast measure, while keeping WCAG 2 ratios where AA conformance is required. Its palette validator scripts also gained a function:

```
apca(text, background)
```

Rosa can have the skill say white or near-black for each segment, and `apca(text, background)` is available in the validator scripts for a text and background pair. For work where AA conformance is required, the skill stays with WCAG 2 ratios.